**Attach Bundle on an existing attachment (Claude Tag API, beta)**

Attach Bundle is the Claude Tag endpoint that attaches a Bundle to a Slack channel or a Slack workspace, and the attachment is represented by a Bundle Target.

```
POST /v1/organizations/claude_tag/bundles/{bundle_id}/targets
```

If the Bundle is already attached to the channel or workspace named in the request, the endpoint returns the existing Bundle Target. This holds for channels and for workspaces alike.